**Here's an odd one. After a clean worker shutdown, the agent's newly written notes reached the memory store, but a note it had removed is still listed there. Bug?**

That is expected behavior for a self-hosted worker in Claude Managed Agents (beta). When a worker is canceled during a session that has memory stores attached, its shutdown uploads files that are new or changed and then removes the store directories from the host. Deletions are left out of that final step. So additions and edits arrive in the store, while a memory that the agent deleted remains there. The exception is timing: if a sync earlier in the session had already deleted that memory from the store, it stays gone. Your removed note had not been deleted by an earlier sync when the worker was canceled.